**Deploying plugins from a directory (Claude Desktop on 3P)**

Deploying plugins from a directory is the alternative to a plugin marketplace in Claude Desktop on 3P. A marketplace, the `marketplace.json` catalog that lists an organization's plugins, is hosted in a git repository or on an HTTPS host. Directory deployment is the method for administrators whose devices can't reach a git server or an HTTPS file host.